Two colleagues who each pay for a Pro plan disagree over lunch. One says Claude Sonnet 4.6 disappeared on December 8; the other insists she was still picking it in her terminal a week later.

Both can be right, because the removal happened on two dates in two products. In Claude, Sonnet 4.6 could no longer be chosen in the model selector as of December 8, 2026, on the Free, Pro, Max, and Ultra plans. In Claude Code, it left the model list as of December 17, 2026, on the Pro, Max, and Ultra plans. The plan lists also differ: Free appears only in the first. In both products, Anthropic recommends Claude Sonnet 5.5 as the replacement.